**Q: New coordinator here. Which consent papers does the clinical-trial-protocol skill expect, who signs them, and where do they end up?**

Anthropic's clinical-trial-protocol skill (anthropics/life-sciences repository) names three kinds of documents. Adults get an informed consent form (ICF). Minors under 18, if the study includes them, give assent. There are also optional consents for future use of specimens or data and for genetic research. Two people sign and date the form: the participant, or their LAR (legally authorized representative), and the person obtaining consent. The original stays in the study records, the participant receives a copy, and the consent is documented in the medical record.